A pacing component in a property-management app updates its count of remaining requests only on successful responses, so the count drifts whenever a batch contains errors.

The app talks to the Claude Tag API, the Claude Enterprise-only beta for managing Claude Tag in Slack. Once the API has checked a request against its budget (reads for `GET`, changes for `POST` and `DELETE`), the response carries three headers for that budget, whatever the status:

- `anthropic-ratelimit-requests-limit`
- `anthropic-ratelimit-requests-remaining`
- `anthropic-ratelimit-requests-reset`

The component should therefore look for them on error responses as well as successes. It must also allow for their absence: a request refused before the budget check, such as one with a wrong key, scope, or headers, has none of the three. In that case the component keeps its previous count and reports the failure.